**Configuring HD: Zoom Meeting SDK Compared with Zoom Video SDK**

The Zoom plugin at `partner-built/zoom-plugin` in Anthropic's knowledge-work-plugins repository includes an HD Video Resolution guide on getting 720p and 1080p in Zoom Web SDKs. It calls for two skills, zoom-meeting-sdk (Web) and zoom-video-sdk (Web), and it shows a different configuration for each SDK.

**Meeting SDK: one option at initialization.** The guide passes `videoResolution` to `ZoomMtg.init`:

```javascript
ZoomMtg.init({
  leaveUrl: 'https://your-site.com',
  disablePreview: false,
  videoResolution: '720p',  // or '1080p'
  success: () => {
    console.log('Init success');
  }
});
```

The SDK renders into a responsive container styled `width: 100%; max-width: 1280px; aspect-ratio: 16/9`. A check with `getBoundingClientRect()` logs a warning that video will be downscaled when the width is below 1280 or the height below 720. Component View also bounds each layout: Speaker runs from 240 × 135 to 1440 × 810 at 16:9, Gallery from 720 × 411 to 1440 × 720 at 16:9, and Ribbon from 240 × 135 to 316 × 720 with a variable aspect ratio.

**Video SDK: separate calls for capture and subscription.** Capture is set when video starts, where `hd: true` enables 720p and `fullHd: true` enables 1080p if supported:

```javascript
await stream.startVideo({ hd: true, fullHd: true, captureWidth: 1280, captureHeight: 720 });
```

Subscription uses the `VideoQuality` enum, whose values are Video_90P = 0, Video_180P = 1, Video_360P = 2, Video_720P = 3 and Video_1080P = 4. Either of two calls requests a given quality for a user's video:

```javascript
await stream.attachVideo(userId, VideoQuality.Video_720P);
await stream.renderVideo(canvas, userId, 1280, 720, 0, 0, VideoQuality.Video_720P);
```